Thirty days of inactivity, or a different cleanup period chosen by the administrator, is the point at which a member's computer can remove a local Cowork task for good. Backing up local work therefore belongs among the preparations that come before the setting is turned on. This permanent deletion of inactive Cowork (local mode) tasks in Claude Desktop becomes possible once a Claude Enterprise organization has the HIPAA configuration applied.